A charity that sorts thousands of volunteer feedback forms lets its agent spread the work across many background agents. The treasurer asks what stops a single large upload from spending too much.

A session budget is the answer in Claude Managed Agents (beta). With dynamic workflows on (`multiagent: {"type": "multiagent_20261001", "workflows": {"type": "enabled"}}`), the agent can write a program that runs many agents in phases, and every agent in such a run consumes tokens. Any session whose agent has workflows enabled should therefore have a budget. The amount is given in cents: "500" means $5, so "5" would be five cents.

The `system` prompt also helps, by reserving runs for large batches and having the agent handle a few forms itself. Setting `workflows: {"type": "disabled"}` turns runs off altogether. The type isn't available on Amazon Bedrock.